**Tracing one lever: add-on M&A in the value-creation-plan skill**

Add-on M&A, the purchase of further businesses by a portfolio company, appears at several points in `value-creation-plan`, a private-equity skill in Anthropic's anthropics/financial-services repository.

**As a revenue lever.** Bolt-on acquisitions that add revenue and capabilities are one of five revenue growth levers. The other four are organic growth through price increases, volume growth and market expansion; cross-sell or upsell of new products to existing customers; new market entry by geography, vertical or channel; and sales force effectiveness, which covers hiring reps, improving conversion and shortening the cycle. Like each of them, an add-on lever is written up with its current and target state, dollar revenue impact, timeline to impact, required investment and a high, medium or low confidence level.

**As a strategic lever.** Under strategic or multiple expansion, add-on acquisitions and tuck-ins are called platform building. That group also holds the shift from project revenue to recurring or subscription revenue, market positioning through category leadership and brand building, management upgrades through key hires that professionalize the business, and ESG/governance work such as board formation and reporting improvements.

**As a row in the EBITDA bridge.** The bridge walks from current to target EBITDA across Years 1 to 5. It opens with base EBITDA, then lists organic revenue growth, pricing, add-on M&A, COGS savings, OpEx optimization and technology investment, and closes with pro forma EBITDA and margin.

**As a timing priority.** The skill's notes say that add-on M&A is often the largest value creation lever and that the pipeline should start on Day 1. Its 100-day plan lists beginning add-on M&A pipeline development under Days 31-60.